**We deploy with Argo CD and my laptop has Helm 4.0. Is that good enough to take our self-hosted Claude Managed Agents sandboxes on GKE from `v1alpha1` to `v1beta1`?**

Not yet, on either count. Moving from the Agent Sandbox `v1alpha1` API to `v1beta1` calls for either Helm 3 or Helm 4.1.1 or later, so Helm 4.0 falls outside the requirement. Argo CD's automated sync, like any other automated sync, must stay turned off until its source matches the changes you make.

Three more things are required: a server that already runs the latest release of self-hosted Claude Managed Agents, that release's archive with its images pushed, and cluster administrator rights.